To get the speech in a video as text with timestamps, to retrieve a transcript, or to have subtitles burned into the picture, a Claude user can turn to one marketplace connector for all three. That connector is VideoDB, whose listing presents these functions together as "Transcribe and add captions."